Greeting-card verses at a print shop come from the Claude API, and the owner has two conditions: one fast option that costs no more than today, and one under a fixed amount per verse. The developer's best candidate measures a sliver above today's figure, and he is about to strike it out.

Rule 3 of a measured latency search, a staged comparison of many latency changes on an eval, says how to read this. The cost limit per task is applied to whole configurations. A cost per task that falls within the noise of the limit counts as within the limit, and "no more than today's cost" gets the same allowance. If the sliver is inside the noise, the candidate qualifies as costing no more than today. The limit per task is separate from the budget for measuring, which pays for the experiments.